On Friday, an on-call engineer at a food-delivery company patched the dispatch assistant's prompt with a direct API call. On Monday, the deploy step that syncs the assistant from the repository refuses to run.

The assistant is a Claude Managed Agents (beta) agent, a persisted and versioned configuration, defined as a version-controlled file and synced with the CLI command `ant apply`. An update made outside the files makes the next `ant apply` refuse to run, and Friday's `POST /v1/agents/{id}` call was such an update.

The right route depends on how the agent is managed. For an agent not managed with `ant apply`, `POST /v1/agents/{id}` is the normal way to change behavior. For one that is, the engineer edits the agent's file and re-runs:

```
ant apply
```

The team's on-call runbook should send urgent prompt fixes through the file as well.